**Eight blocks in my Claude request, `cache_control` on the eighth only. How many cache entries get created, and what invalidates them?**

One entry. Claude prompt caching writes a single entry for each block marked with `cache_control`, and that entry is a cumulative hash of the prefix: blocks 1 through 8 together in your case. Positions 1 through 7 get no entries of their own from this request. Since the hash covers everything up to and including the marked block, a change to block 8 produces a different hash on the next request, and so does a change to block 2 or any other earlier block. Marking a second block, say block 4, would write one more entry, hashed over blocks 1 through 4.